**Finding a pixel's samples in a YUV420 frame from the Zoom Video SDK**

Reading the samples for pixel (x, y) in a YUV420 frame takes two different offsets. The Y buffer is read at row times full width plus column. The U and V buffers share one offset, built from half the row, half the width and half the column.

```cpp
int yIndex = y * width + x;
int uvIndex = (y / 2) * (width / 2) + (x / 2);
```

These lines sit inside the loops of `ConvertYUV420ToRGB`, the Windows conversion example in the Zoom plugin, a partner-built plugin in Anthropic's knowledge-work-plugins GitHub repository.